A digest handoff that dead-letters on the first scheduled run is what happens when the House style → Reg digest field in the regulatory-legal configuration has no channel in it. The orchestrator reads that field in order to pass the `handoff_request` from `digest-writer` on to a separate Slack send worker, since the agent by design posts nothing to Slack directly. Delivery by email or to a Confluence page is arranged by changing the handoff target in the orchestrator allowlist. This arrangement belongs to Reg Monitor, Anthropic's `reg-monitor` Managed Agent template in claude-for-legal.